**When one MCP tunnel certificate result is missing**

Two good results out of three aren't enough for a server certificate that you issued for a Claude Enterprise MCP tunnel. If the trust, hostnames, or key result doesn't appear, the certificate hasn't passed. Look at both certificates, the certificate authority's `ca.crt` and the server's `tls.crt`, against the certificate requirements. After that, issue a new server certificate that produces all three results in the server certificate check.